**Q: I assumed big enterprises get more out of AI-written personalized content than small firms do. Does the survey data back that up?**

It shows the opposite. In the 2026 State of AI Agents Report on claude.com, personalized content creation was rated among the most impactful agentic tasks by 32% of startups and SMBs but only 23% of enterprises, and 25% of respondents overall. That made it the lowest-ranked task in the chart. After the two leaders, data analysis and report generation and internal process automation, the order was managing and summarizing internal knowledge bases (41%), complex customer query resolution (35%), competitor and market monitoring (30%) and then personalized content creation.